`SKILL.md` is described in the Zoom plugin's OAuth 5-Minute Preflight Runbook as the agent-skill standard entrypoint. The runbook, part of the partner-built Zoom plugin for Claude in anthropics/knowledge-work-plugins, adds that `SKILL.md` also serves as a navigation convention for larger skill docs. It places itself in a different category: the runbook is a recommended operational convention and is not a required skill file.